**I embed srt on Linux, and a wildcard write rule under my `[WIP] project` folder seems to do nothing. How do I find out which entries are affected?**

On Linux, `allowWrite` and `denyWrite` in Anthropic Sandbox Runtime (srt) take no patterns. That holds even beneath a folder whose name contains `*`, `?`, `[` or `]`, so a pattern under `[WIP] project` is skipped there.

Call `SandboxManager.getLinuxGlobPatternWarnings()` to see what is involved. It names every write entry with those characters that is not marked with `"literal": true`, and every read entry whose pattern is skipped. Both kinds are listed whether or not srt applies the entry as a path, so a warning does not by itself mean that the entry has no effect.